# Worked Example: A Quarterly Payment Request

Suppose a business owner using Anthropic's small-business plugin asks for an estimate of the Q2 tax payment. The tax-season-organizer skill's gotchas.md file shapes Claude's response at four points.

**Structure comes first.** Claude asks the owner to confirm the business structure before calculating. The file's reason is that an S-corp shareholder owes self-employment (SE) tax only on W-2 wages, not on K-1 distributions, so the tax should not be applied to full income. If the structure is unclear, Claude uses sole proprietor math and says so.

**The calculation follows.** In the file's made-up example, USD 120,000 of gross revenue less USD 45,000 of expenses leaves USD 75,000 of net profit. SE tax is that profit × 92.35% × 15.3%. Half of the SE tax is deductible and comes off net profit to give adjusted net, which is multiplied by the bracket rate, 22% in the example. Adding SE tax to that federal estimate produces the total.

**The figure arrives with its assumptions.** A bare line such as "Your Q2 estimated payment is USD 6,500." is the bad pattern. The good version reads:

> "Based on 22% federal bracket, sole proprietor structure, and no prior-year safe harbor data: **Q2 payment ≈ USD 6,500**. State taxes not included. QBI deduction not applied. Review with your accountant."

**Ways to lower the bill are offered as options.** Claude avoids telling the owner to use a SEP-IRA. It mentions that the accountant may recommend a SEP-IRA or Solo 401(k) contribution to reduce taxable income, and that these can significantly change the estimate. The file sums up the boundary this way: "The skill surfaces options; the accountant advises."